DeepL's plugin for Claude includes eight tools concerned with glossaries, style, and languages. Its glossary tools are `list-glossaries`, `get-glossary-info`, and `get-glossary-dictionary-entries`. Its style and instruction tools are `list-style-rules`, `get-style-rule`, and `get-custom-instruction`. Two language lookup tools, `get-source-languages` and `get-target-languages`, complete this set. All eight are among the 14 tools named on the plugin's Claude marketplace listing.